A transactional lawyer works with very long agreements and finds that AI tools lose the thread halfway through or miss the finer points of her instructions. She wants to know what a legal software vendor saw when it tried a newer Claude model.

Legora commented on Claude Opus 4.7 on Anthropic's Claude for legal teams page. It called the model "a step forward in reasoning for complex legal work," citing stronger consistency across long documents, better handling of nuanced instructions and improved reliability in high-stakes workflows. Legora also described the division of labor as it sees it: Anthropic builds the underlying intelligence, and Legora turns it into production-ready systems by embedding Claude into the workflows, safeguards and interfaces that lawyers can trust in practice.